**Q: I want to benchmark as many Claude models as possible on a web-navigation task using the SDK browser toolset. Which platform gives me the biggest pool?**

Four platforms tie at 14 models: the Claude API, Claude Models on Google Cloud (Anthropic managed), Claude Models on Google Cloud (Google managed) and Microsoft Foundry (hosted on Anthropic). On each, the browser and computer use toolsets of the Python and TypeScript SDKs are in beta through the Messages API with this lineup:

- Claude Opus 5.6, 5.5, 5 and 4.8
- Claude Sonnet 5.6, 5.5 and 5
- Claude Haiku 5.5
- Claude Fable 5.2, 5.1 and 5
- Claude Mythos 5.2, 5.1 and 5

The other platforms list fewer: 11 on Claude Platform on AWS, 10 on Amazon Bedrock and seven on Microsoft Foundry (hosted on Azure).